An executor model's consultation through the Claude API's beta advisor tool can fail in several ways, each reported as an `error_code` in the tool result. A transcript that overflows the advisor model's context window yields `prompt_too_long`. A timeout of the advisor sub-inference (the server-side run of the advisor model) gives `execution_time_exceeded`, rate limiting gives `too_many_requests`, and capacity limits give `overloaded`. An advisor model that isn't available produces `model_not_found`. Once a turn reaches the `max_uses` cap on the tool definition, further advisor calls in that same turn return `max_uses_exceeded`. Every remaining kind of failure is labeled `unavailable`.